A command result can trigger a follow-up prompt, so a session keeps going although the user typed nothing new. The TypeScript Agent SDK identifies that synthetic turn with an `origin` of `kind: "auto-continuation"`. A message sent by the coordinator of an agent team shows `kind: "coordinator"`. One that came in over a channel shows `kind: "channel"`, plus a `server` string naming the MCP server it came from. All three are arms of `SDKMessageOrigin`, and applications should leave them for Claude Code and Anthropic servers to set.